**Project fallback and default location in Claude Code on Google Cloud**

Requests from Claude Code to Claude Models on Google Cloud (Anthropic managed) use `global` as the location in the request URL unless you change it with the optional variable `ANTHROPIC_GOOGLE_CLOUD_LOCATION`. The project ID has a fallback as well: Claude Code takes it from `GOOGLE_CLOUD_PROJECT` if the provider-specific variable isn't set. Setting that specific variable is the recommended approach, and its name is `ANTHROPIC_GOOGLE_CLOUD_PROJECT`.